Four kinds of information make up the sample unanticipated problem report: the protocol's identifiers (title and number, the principal investigator's name, the IRB project number), a detailed account of what happened, the reasoning for classifying it as an unanticipated problem, and the protocol changes or corrective actions taken or proposed in response. The investigator sends this to the reviewing Institutional Review Board (IRB) and to the Data Coordinating Center/lead principal investigator. The list appears as customizable example text in Section 8.4.2 of the NIH/FDA protocol template in Anthropic's clinical-trial-protocol skill.